Sofia set up a `/loop` in a background Claude Code session to recheck a deploy, typed `/exit`, and went home assuming everything had shut down. The next morning she found the loop had kept going.

Detaching never stops a background session. `←`, `Ctrl+Z`, `/exit`, double `Ctrl+C` and double `Ctrl+D` all leave it running. If a `/loop` is waiting for its next iteration when you detach, the loop keeps running and that iteration starts on schedule without you. Background sessions are the ones listed in agent view, the research-preview screen opened with `claude agents`, and they are built to continue with no terminal attached.

If Sofia wants the loop ended, she should stop it before detaching. To end the whole session from inside it, she runs:

```text
/stop
```